A wine-pairing app keeps a shared client module with every Claude API call its team has ever used. Ahead of a switch to AWS, the tech lead wants a quick test for which calls will survive.

The test on Claude Platform on AWS is whether the route has an IAM action mapped to it. Access there is controlled by AWS IAM, and each supported route corresponds to an action in the `aws-external-anthropic` namespace. For example, `POST /v1/messages` maps to `CreateInference`, and `POST /v1/files` maps to `CreateFile`, so both are supported.

A public Claude API route with no mapped action is not available on Claude Platform on AWS, and the gateway denies requests to it. The lead should write down the method and path of each call, look for its action, and treat every call without one as unavailable after the move.